Two assumptions in response parsers deserve an audit when moving from Claude Opus 4.8 to Claude Fable 5.2. The first is that the model's reasoning can be used for anything beyond display. The `thinking` field is display text only, and readable summaries of it come from setting `thinking.display` to `"summarized"`. The second is that the answer occupies position zero:

```python
answer = response.content[0].text
```

That Python line can land on a `thinking` block, since those may arrive ahead of `text` blocks in the Messages API response. Check each block's `type` to find the text.